**Questions and answers: Claude Code Action and its commit-and-pr command**

*What is Claude Code Action?*
It is a general-purpose Claude Code action for GitHub pull requests and issues, kept in the anthropics/claude-code-action repository. According to its README, it can answer questions about code, architecture and programming, analyze pull request changes and suggest improvements, and implement simple fixes, refactoring and new features.

*When does the action activate?*
The README says that it detects when to activate from the workflow context. That context can be an @claude mention, an issue assignment, or an automation task with an explicit prompt.

*Which authentication methods does it support?*
The README lists the Anthropic direct API (with an API key or workload identity federation), Amazon Bedrock, Google Vertex AI and Microsoft Foundry.

*Does the repository include an instruction for committing work and opening a pull request?*
Yes. The command file `.claude/commands/commit-and-pr.md` tells Claude to take a set of changes through to a pull request. It opens with the sentence "Let's commit the changes."

*What does that file ask Claude to do before committing?*
Three checks come first. The wording is "Run tests, typechecks, and format checks."

*What follows the checks?*
The file closes with "Then commit, push, and create a pull request." Committing, pushing and opening the pull request therefore happen in that order, after Claude has run the tests, the typechecks and the format checks.